`claude-sonnet-4-6` is the canonical model ID for Claude Sonnet 4.6, and it maps to a single, fixed model snapshot. Every dateless ID from the Claude 4.6 generation or later works this way. The ID resembles earlier Claude API aliases such as `claude-haiku-4-5`, which point to the most recent dated snapshot of a minor version, but it is not an alias. Nor is it an evergreen pointer that routes to the latest or best-performing version.